Agreeing on what to order and committing money to a vendor are treated as two decisions in Anthropic's Small Business plugin. Sending a purchase order binds cash and draws on the vendor relationship, so an approved buy list does not authorize it. Once the `inventory-planner` skill has drafted one order for each vendor and a cover email in the owner's voice, the owner hears the vendor, line items and total and must say yes again. That second gate is Step 2 of the `restock` skill.